Every test prompt for a conference-call coordinator bot yields a single tool request, so the code path for several requests has never run. The developer needs a prompt likely to exercise it.

To provoke parallel tool use on the Claude API, send `claude-opus-5-6` one question needing several independent lookups: "What's the weather in SF and NYC, and what time is it there?" Supply two tools, shown here for the Python SDK:

```python
tools = [
    {"name": "get_weather",
     "description": "Get the current weather in a given location",
     "input_schema": {"type": "object",
                      "properties": {"location": {"type": "string"}},
                      "required": ["location"]}},
    {"name": "get_time",
     "description": "Get the current time in a given timezone",
     "input_schema": {"type": "object",
                      "properties": {"timezone": {"type": "string"}},
                      "required": ["timezone"]}},
]
```

A `timezone` value looks like America/New_York. The request should trigger parallel calls, which the test verifies by counting more than one `tool_use` block in `response.content`.